# Decision guide: which field tells a TypeScript Agent SDK hook what caused the event?

Several hook inputs in the TypeScript Agent SDK include a field that identifies the origin of the event. The name is often `source`, but its allowed values depend on the event, and one event covered here uses `trigger` instead.

| You want to distinguish | Input type | Field | Values |
|---|---|---|---|
| Origins of a completed model change | `PostModelSwitchHookInput` | `source` | `"command"`, `"picker"`, `"sdk"`, `"auto"`, `"resume"` |
| Kinds of setup | `SetupHookInput` | `trigger` | `"init"`, `"maintenance"` |
| Kinds of configuration change | `ConfigChangeHookInput` | `source` | `"user_settings"`, `"project_settings"`, `"local_settings"`, `"policy_settings"`, `"skills"` |
| Ways a directory was added | `DirectoryAddedHookInput` | `source` | `"slash_command"`, `"register_repo_root"` |

**Choose `PostModelSwitch` to react once the model has changed.** It fires after the session's model changes, whereas `PreModelSwitch` fires before a requested switch takes effect. The two inputs have identical field names, but `"auto"` and `"resume"` appear only in the post-switch `source`. A branch list copied from a `PreModelSwitchHookInput` handler therefore misses two cases.

**Read `trigger` for `"Setup"`.** It is the only field that `SetupHookInput` adds beyond the base fields and the event name.

**Pair `source` with `file_path` for `"ConfigChange"`.** The path is optional on this input, so rely on `source` when you need a value that is always there.

**Use `"DirectoryAdded"` to separate the command from the SDK.** A directory added through `/add-dir` reports `"slash_command"`, and one added by the SDK control request reports `"register_repo_root"`. In both cases `directory` is an absolute path.